Instructions that Claude drafts may run longer than the job needs, and the user can shorten them without leaving the conversation. First have Claude display the markdown text as it would look in the opened file. Then give feedback, for instance to keep only the first rule, and finish by telling Claude to create it. Any version saved earlier in that chat should be replaced by the trimmed one. This is how a user reviews and revises a skill, Claude's folder of written instructions.